# Code review: a latency benchmark for prompt caching with the Anthropic Python SDK

The notebook under review measures time-to-first-token (TTFT, the delay before response text appears) for a large cached context. It follows the Claude Cookbook example of speculative prompt caching (May 15, 2025), the pattern of warming the cache while a user types. `large_context` and `DEFAULT_CLIENT_ARGS` (the `system` prompt and `max_tokens`) are defined earlier.

```python
from anthropic import AsyncAnthropic

MODEL = "claude-sonnet-5-5"
client = AsyncAnthropic()

message = {
    "role": "user",
    "content": [{"type": "text", "text": large_context}],
}

start_time = time.time()
await client.messages.create(messages=[message], model=MODEL, **DEFAULT_CLIENT_ARGS)
elapsed = time.time() - start_time
```

**Setup: approved.** `AsyncAnthropic` and `claude-sonnet-5-5` match the example, which installs its dependencies with `%pip install anthropic httpx` and uses `asyncio` for background work.

**The context is not marked for caching.** The example adds `"cache_control": {"type": "ephemeral"}` to the `"type": "text"` block that holds the context inside the user message. This block lacks it.

**Runs are not isolated.** The example starts its context text with a current timestamp so that different runs don't share a cache. Add the same:

```python
text = f"""
Current time: {datetime.datetime.now().strftime("%Y-%m-%d %H:%M:%S")}
{large_context}"""
message = {
    "role": "user",
    "content": [{"type": "text", "text": text, "cache_control": {"type": "ephemeral"}}],
}
```

**The timer measures the whole response.** `elapsed` is taken after the call returns. To capture TTFT, stream the response and stop the clock at the first chunk that contains more than whitespace:

```python
start_time = time.time()
first_token_time = None
async with client.messages.stream(
    messages=[message], model=MODEL, **DEFAULT_CLIENT_ARGS
) as stream:
    async for text in stream.text_stream:
        if first_token_time is None and text.strip():
            first_token_time = time.time() - start_time
            break
```

The `text.strip()` test keeps a blank chunk from counting as the first token.